`"type": "multiagent_20261001"` goes inside `multiagent`, a top-level field of `agents.create()` and `agents.update()` in Claude Managed Agents, and lets that agent delegate to others. The field is not a `tools[]` entry. Because the roster of delegates is resolved from this coordinator config, `sessions.create()` takes nothing for it. The type needs the `managed-agents-2026-04-01` beta header, which the SDK sets automatically; on Amazon Bedrock, `multiagent` accepts only the older `coordinator` type. In Python:

```python
orchestrator = client.beta.agents.create(
    name="Engineering lead",
    model="claude-opus-5-6",
    multiagent={
        "type": "multiagent_20261001",
        "subagents": {"type": "enabled", "predefined_agents": [reviewer.id]},
    },
)
```